To receive state attorney general announcements as a feed rather than by checking a web page, Texas and Washington are two options. For Washington, a reader goes to `https://www.atg.wa.gov/news` and subscribes there to any of three separate RSS feeds: news, AGO opinions or consumer alerts. For Texas, press releases have a direct RSS address, `https://www2.texasattorneygeneral.gov/feeds/feeds.php?feed=pr`. These addresses, checked in May 2026, are among the US state entries in the Regulatory Source Catalog that Anthropic's regulatory-legal plugin (claude-for-legal) provides for its reg-feed-watcher skill.